**For a weather lookup on Claude Opus 5.6, I figured the follow-up call only needs new messages. Do the settings really get sent twice?**

In a two-call weather lookup with Anthropic's Python SDK, both `client.messages.create` calls carry the same `model`, `max_tokens`, `thinking` and `tools`, and only `messages` grows. Claude Opus 5.6 calls `get_weather` in the first response and might think first. The answer comes from the second response's `text` blocks:

```python
import anthropic

client = anthropic.Anthropic()

weather_tool = {
    "name": "get_weather",
    "description": "Get the current weather for a location.",
    "input_schema": {
        "type": "object",
        "properties": {"location": {"type": "string", "description": "The city name."}},
        "required": ["location"],
    },
}
question = {"role": "user", "content": "What's the weather in Paris?"}

response = client.messages.create(
    model="claude-opus-5-6",
    max_tokens=16000,
    thinking={"type": "adaptive", "display": "summarized"},
    tools=[weather_tool],
    messages=[question],
)

tool_results = [
    {"type": "tool_result", "tool_use_id": block.id, "content": "Current temperature: 72°F"}
    for block in response.content
    if block.type == "tool_use"
]

continuation = client.messages.create(
    model="claude-opus-5-6",
    max_tokens=16000,
    thinking={"type": "adaptive", "display": "summarized"},
    tools=[weather_tool],
    messages=[
        question,
        {"role": "assistant", "content": response.content},
        {"role": "user", "content": tool_results},
    ],
)

for block in continuation.content:
    if block.type == "text":
        print(block.text)
```